An order-desk tool for a wholesale bakery handles two kinds of PDF requests: summaries and form filling. Its developer worries that a long form-filling guide will weigh down every summary. Agent Skills, directories of instructions and resources that Claude reads through bash, avoid this, because Claude opens a file referenced from the main `SKILL.md` only if the task calls for it.

Take a custom Skill called `pdf-processing`. Asked to extract and summarize a PDF's text, Claude reads `SKILL.md`, sees that no form is involved, and leaves `FORMS.md` unread. A request to fill out a PDF form goes one step further. With a PDF Skill at `/mnt/skills/pdf/`, Claude makes two reads in order:

```bash
cat /mnt/skills/pdf/SKILL.md
cat /mnt/skills/pdf/forms.md
```

So the form guide belongs in a separate file that `SKILL.md` links to, where it costs no tokens until read.